**Q: I set a one-hour lifetime on my Claude API federation rule, but the tokens expire sooner. Is that a bug?**

Probably not, since the configured lifetime is subject to a cap. `token_lifetime_seconds` sets the lifetime of access tokens minted through the rule. It accepts 60 to 86400 seconds and defaults to 3600 (1 hour). Minted tokens are capped by this formula, in seconds:

```
max(60, min(this value, 2 × remaining assertion validity))
```

The assertion is the identity token that your workload presents at exchange. With a setting of 3600 and an assertion that has 600 seconds left, the cap is 1200 seconds. With only 20 seconds left, twice that is 40, so the 60-second floor applies.